`mcp_server_name` is the key that ties an `mcp_toolset` entry to a declared MCP server in Claude Managed Agents (beta). Its value repeats the `name` used in the agent's `mcp_servers` array, so a server named `"github"` gets `mcp_server_name: "github"`. In the Ruby SDK, the entry goes in the `tools` array of `client.beta.agents.create`, and the built-in toolset `agent_toolset_20260401` can appear in that array too.

```ruby
mcp_servers = [{type: "url", name: "github", url: "https://api.githubcopilot.com/mcp/"}]
tools = [{type: "mcp_toolset", mcp_server_name: "github"}]
```